**/ankra-ship-service and /ankra-promote**

`/ankra-ship-service` and `/ankra-promote` are two slash commands in the Ankra plugin for Claude. The first ships the code in the current repository to a live, verified deployment on Ankra Pipelines and, in its description's words, will "wire day 2". The second promotes a verified change from dev or staging to production across one or many clusters.

```
/ankra-ship-service
/ankra-promote
```